**A colleague told me 401s in the proxy log of a Claude Enterprise MCP tunnel are always harmless. We get one on the tool call itself, after sign-in. Ignore it?**

No, your colleague's rule is too broad. A `401` in the `status` field of an `mcp-proxy` `request completed` line is normal before the member has signed in with **Connect** in claude.ai. That exception doesn't extend to the tool call. For the call that the signed-in member asks Claude to make, only `200` or `202` shows a working tunnel, and every other status means you need to find where the request failed. Compare the line's timing with the member's sign-in and tool call on your Docker Compose host to see which case you have.